For people who want to discover, manage, monitor, and govern data and AI artifacts across their data platform, the Claude plugin marketplace on claude.com carries an entry aimed at that work. The stated scope covers both kinds of artifact, data and AI, and extends across the user's data platform. This plugin goes by the name Knowledge Catalog, and by its listing's own description, it supports these four tasks through a connection to Knowledge Catalog.